**Half of an A/B test returns errors**

To compare models, a language learning app splits its conversation practice traffic between Claude Sonnet 5.5 and a second Claude model. Both arms share one request template containing `thinking: {"type": "between_tools"}`, which turns off up-front thinking on Claude Sonnet 5.5. The first arm works. Every request in the second gets a 400 `invalid_request_error` from the Claude API that begins:

```text
"thinking.type.between_tools" is not supported for this model.
```

Only Claude Sonnet 5.5 accepts `between_tools`; every other model, Claude Sonnet 5.6 included, refuses it. The developer gives the second arm its own template, either omitting the `thinking` field (`Thinking` in the C# and Go SDKs) or sending a value which that model accepts. If the second model has thinking always on, setting `output_config.effort` to `low` minimizes its thinking.